# Claude Code variables that a settings file can't always supply

Claude Code takes environment variables from the shell and from the `env` key of a `settings.json` file. Some variables restrict the second route, in two different degrees.

The first group is ignored in project and local settings. It includes three variables for claude.ai authentication. `CLAUDE_CODE_OAUTH_TOKEN` carries an OAuth access token created by `claude setup-token`; it stands in for `/login` in SDK and automated environments and outranks credentials stored in the keychain. `CLAUDE_CODE_OAUTH_REFRESH_TOKEN` carries a refresh token that `claude auth login` exchanges without opening a browser, and it is good for a single exchange, which replaces it. It needs `CLAUDE_CODE_OAUTH_SCOPES`, the space-separated list of scopes it was issued with. Also in this group is `CLAUDE_CODE_MCP_TOOL_DISCOVERY` (v2.1.333 or later). Its value `1` signals to most MCP servers that tool search or Code Mode is on by adding `com.anthropic/tool-search` and `com.anthropic/code-mode` to the `_meta` of `tools/list` requests. Its value `0` leaves out those keys, which Claude Code can otherwise send by default.

The second group can't be set by any settings `env` block, and Claude Code exports these variables itself. They appear in sessions that bind an inbox socket, the path where other sessions on the machine deliver messages. `CLAUDE_CODE_MESSAGING_SOCKET` (v2.1.224 or later) gives hooks and Bash commands that path. Every session exports its own socket instead of a parent's, arriving messages pass through the session's inbound controls, and a session that starts with messaging on binds the socket before its first hook runs. `CLAUDE_CODE_MESSAGING_TOKEN` (v2.1.228 or later) reaches the same hooks and commands, and a script can send it when posting to the socket. A token shared by accident can be revoked.